A Python developer who wants the arguments of Claude's tool calls validated and type-checked can describe the expected data as Pydantic models and pass each tool input through them. A complete demonstration of this pattern builds a chatbot with one client-side tool, `save_note`, which runs in the application's code and handles a note, its author and some metadata. That demonstration appeared in the Claude Cookbook on April 12, 2024, under the title "Note-saving tool with Pydantic and Anthropic tool use", and it uses the Anthropic Python SDK to call the Claude API.